How long should an editor plugin keep a placeholder open for an explanation that is still being written? One developer, whose plugin explains build errors through Claude Managed Agents, added expiry timers and a check for duplicate "new message" signals.

Live previews, enabled per connection with `event_deltas[]`, come with a guarantee that replaces both. A connection emits at most one `event_start` (the announcement of an upcoming event) per `event_id`, and the buffered event is the last thing that connection delivers for that `id`.

The plugin can create the placeholder on `event_start`, append each `event_delta`, and free the entry once the `agent.message` with the same `id` arrives, since no late fragment follows it. One exception needs handling: if the turn errors or is interrupted, the buffered event may never come. `span.model_request_end` still arrives, and any unreconciled placeholder should be closed then.